The `signature` field of a `thinking` block was where the Claude API placed the full, encrypted thinking of Claude 4 models under the default extended thinking behavior announced on May 22, 2025. That was the day Anthropic launched Claude Opus 4 and Claude Sonnet 4, both with extended thinking capabilities. By default, these Claude 4 models returned a summary of the full thinking process, while the complete thinking came back encrypted in `signature`.